**I've heard that Claude's Research gives you sources you can check and still finishes in minutes. Is that what Anthropic claims?**

Yes. In its April 15, 2025 announcement, Anthropic said that Research, the feature in which Claude runs multiple searches across the web and a user's work context, delivers thorough answers "complete with easy-to-check citations." It also said that the answers are high-quality and comprehensive and arrive in minutes, which makes the feature practical for the several research tasks a person handles during a workday. Anthropic singled out this pairing as the distinguishing trait: "It's this balance of speed and quality that sets it apart." These are the company's own descriptions of the feature.